**Decision Guide: Which Part of Brand Voice Fits Your Starting Point**

The listing for Brand Voice, a plugin in the Claude marketplace, describes a starting condition in which brand knowledge lives with a few senior people and in scattered documents. It says the plugin gathers that knowledge into guidelines Claude can act on, so institutional knowledge is no longer a bottleneck. The component to reach for depends on what you already have.

**You don't know where the materials are.** The discover-brand agent is meant for this case. It searches enterprise platforms on its own for brand-related documents, transcripts and design assets. A skill of the same name orchestrates autonomous discovery across nine platforms: Box, Confluence, Figma, Gong, Google Drive, Granola, Notion, SharePoint and Slack.

**You have brand documents.** The document-analysis agent extracts voice attributes, messaging, terminology and examples from them.

**You have sales call transcripts.** The conversation-analysis agent extracts brand voice patterns, messaging effectiveness and tone variations.

**You have source materials and want guidelines.** The guideline-generation skill builds brand voice guidelines from them. It is intended for requests like "create a style guide", "extract brand voice" or "generate brand guidelines".

**You have guidelines and want content.** The brand-voice-enforcement skill applies the guidelines to content creation. It is the last of the plugin's three skills, alongside discover-brand and guideline-generation.